Turning live S&P Capital IQ data into a formatted, audience-specific Word profile of a single company is the job of one skill in the anthropics/financial-services GitHub repository from Anthropic. The data arrives through the Kensho LLM-ready API MCP server, and the finished file is a professionally styled tear sheet. This skill belongs to the partner-built S&P Global plugin, where it is named `tear-sheet` and titled "Financial Tear Sheet Generator".